**Dumb question, but is `upstream.tls.ca_file` typed literally with the dots? And should I paste a fresh `upstream` block for my new route on the Claude Enterprise MCP tunnel?**

No on both counts. A dot marks a nested key, so that name means `ca_file` inside `tls` inside `upstream`. If an `upstream` key already exists, add to it instead of creating another. `upstream.tls.include_system_cas`, for example, is written this way:

```yaml
upstream:
  tls:
    include_system_cas: true
```

These proxy settings live under `gateway.config` in your chart values, or in `config/mcp-proxy.yaml` on Docker Compose. All routes on the tunnel share them, so whatever you change for the new MCP server must keep what your other servers need.